**`${CLAUDE_PROJECT_DIR}` in a Claude Code plugin**

`${CLAUDE_PROJECT_DIR}` is one of three path variables that a Claude Code plugin uses in place of fixed paths. Its value is usually the directory the session started in. The other two point at the plugin's own locations: `${CLAUDE_PLUGIN_ROOT}` is the install directory and `${CLAUDE_PLUGIN_DATA}` is the directory that survives updates. Claude Code substitutes the variable in places such as hook commands and skill content.

```text
${CLAUDE_PROJECT_DIR}
```